Geekbot can be connected to Claude, and its Claude marketplace listing names six things a user can then do: submit standup reports, answer daily check-ins, create polls and surveys, review team updates, read status reports and summarize weekly recaps. One condition applies, which the listing states directly: "This feature requires a Geekbot paid plan." Geekbot itself is an assistant for Slack and Microsoft Teams.